**Q: I use LlamaIndex in Python. Is there a way to hand Claude a picture and get typed fields back instead of a paragraph?**

Yes. The Claude Cookbook's LlamaIndex multi-modal notebook, published March 8, 2024, does this with LlamaIndex's `MultiModalLLMCompletionProgram`. That class bundles four things into one callable program: a Pydantic class describing the output you want, the image documents to read, a prompt template, and an `AnthropicMultiModal` LLM, which is LlamaIndex's wrapper for image understanding with Anthropic models. The two imports are:

```python
from llama_index.core.program import MultiModalLLMCompletionProgram
from llama_index.multi_modal_llms.anthropic import AnthropicMultiModal
```

In the notebook the program read a sample image of stock trades and produced a Pydantic object listing a fund and its tickers.